Four entries in a draft IAM policy say nothing about buckets, so an approver at a bowling-alley chain asks the league-scheduling team to justify them. Each acts on the organization as a whole, and all four belong in a custom policy for setting up Enterprise Frontier Safeguards, in beta on Claude Platform on AWS. They are `aws-external-anthropic` actions allowed on `Resource: "*"`.

`GetAccountPrograms` reveals what Anthropic has approved for the organization. `GetAccountWorkspacePolicy` displays the organization's policy for new workspaces, and `UpdateAccountWorkspacePolicy` modifies it. `UpdateComplianceSettings` changes the Compliance API setting. That setting matters during setup, because Anthropic refuses the save that turns the feature on for a workspace if the Compliance API is off and Access Transparency therefore can't turn on.

They stay in the policy even if the "IAM actions for Claude Platform on AWS" page omits them.